The 2026 Agentic Coding Trends Report is a guide that Anthropic published on claude.com. It identifies eight trends that Anthropic predicts will define agentic coding in 2026. Anthropic says in the report that the predictions were inspired by its own experiences working with customers. The eight trends are offered as predictions about 2026, and the guide is listed as a 25-minute read.